**I've got AWS credentials in my shell and want to list a memory store's contents on Bedrock using nothing but curl. How do I authenticate?**

Use curl's AWS SigV4 request signing. This call hits List Memories in the Claude API beta on Amazon Bedrock:

```bash
curl https://bedrock.$AWS_REGION.amazonaws.com/anthropic/v1/memory_stores/$MEMORY_STORE_ID/memories \
    -H 'anthropic-version: 2026-10-21' \
    -H 'anthropic-beta: managed-agents-2026-04-01' \
    --aws-sigv4 "aws:amz:$AWS_REGION:bedrock" \
    --user "$AWS_ACCESS_KEY_ID:$AWS_SECRET_ACCESS_KEY" \
    -H "x-amz-security-token: $AWS_SESSION_TOKEN"
```

The `--aws-sigv4` option takes `aws:amz:$AWS_REGION:bedrock`, and `--user` supplies your access key ID and secret access key separated by a colon. The session token travels in the `x-amz-security-token` header. Your region appears in both the hostname and the signing string, and `$MEMORY_STORE_ID` is the store's `memstore_...` ID.